`order=desc` reverses the sequence in which the Compliance API returns messages from a remote (cloud) session transcript for a Claude Enterprise organization. Without it, the oldest message comes first.

```bash
curl --fail-with-body -sS -G \
  "https://api.anthropic.com/v1/compliance/apps/sessions/remote/cse_01WpQrStUvXyZaBcDeFgHjK6/messages" \
  -H "x-api-key: $ANTHROPIC_COMPLIANCE_ACCESS_KEY" \
  -H "anthropic-version: 2026-10-21" \
  --data-urlencode "order=desc"
```

In either direction, store the messages in the order they arrive. Their `created_at` values are commit timestamps, which consecutive messages can share or slightly invert, so sorting on that field is unreliable.